A recipe app sends the same style instructions, roughly 700 tokens long, with every request. Its code already asks the Claude API to cache the prompt, yet on Claude Opus 4.8 no cache entry was ever created. One engineer proposed padding the instructions with extra text to make them long enough.

The cause is the minimum cacheable prompt length in prompt caching: prompts below it are too short to cache. On Claude Opus 4.8 the minimum is 1,024 tokens, which a 700-token prompt doesn't reach. On Claude Fable 5.2 (`claude-fable-5-2`) it is 512 tokens.

After the app migrates to Claude Fable 5.2, the same prompt clears the minimum and can create cache entries, with no code changes and no padding. During the migration, the team should review other prompts near the threshold as well, since any prompt of 512 tokens or more can create an entry on Claude Fable 5.2.